At an architecture firm with a Claude Enterprise account, the designers use chat, the project coordinators use Cowork, and two developers use Claude Code. Dev, the operations partner, is an Owner of the organization. He wonders whether one review can cover all three, and whether the firm's IT specialist, who is not an Owner, can help with it.

Both are possible with Security Center, which Anthropic's Claude changelog announced as generally available on Claude Enterprise. It lets Owners, and members they choose, review the organization's security settings for chat, Cowork, and Claude Code.

Dev can open it himself on the web in Organization settings > Security posture. To bring in the IT specialist, the firm needs her custom role to include Security posture access, since that is what allows a member who is not an Owner to open the page.